**Practice problems: reading key hashes after a signature failure**

Background: `axt-verify` checks checkpoints, the signed statements that commit to an organization's Access Transparency log (beta) on Claude Platform. Each release has signing keys built in and derives the expected origin from the Console-sourced UUID in `--org`, so neither comes from the API. A checkpoint needs the right origin, a well-formed signed note and a valid signature from every built-in key, or the tool exits with `1`. On a signature failure it prints 8-hex-digit hashes for every signature on the checkpoint and for the trusted key whose signature is missing or invalid. The labels A, B and X below stand for such hashes.

**Problem 1.** Anthropic's published key fingerprints list ECDSA key B as signing today. The checkpoint has B, and your release trusts ECDSA key A.
*Answer.* Install the release that carries B. Upgrading on the switch date is the expected step after a rotation.

**Problem 2.** It is the switch date of a planned rotation. Which key do you compare?
*Answer.* The old or the new ECDSA key, whichever the checkpoint names.

**Problem 3.** The checkpoint has hash X, which the published fingerprints do not list.
*Answer.* This is a security finding.

**Problem 4.** The checkpoint also shows the ML-DSA-65 key's hash, and your release lacks that key.
*Answer.* Checkpoints signed from February 5, 2027 have that hash. It never explains the failure unless the release has the key built in.

**Problem 5.** What follows a security finding?
*Answer.* Preserve the state file and output, and report to your Anthropic account representative or Anthropic support (support.claude.com) instead of treating it as transient. An outdated release is the first suspect in a different case: all new events failing because their inclusion proofs miss the signed root hash.